**Q: My parser assumes every artifact "sent to partner" record names the partner, and it just failed on one that didn't. When is that field empty?**

On the Compliance API's `claude_artifact_sent_to_partner` activity (from `GET /v1/compliance/activities`), `partner_mcp_directory_server_id` is an optional string or null. It is absent when the member's Claude app did not report a valid listing ID. When it is present, it holds the tagged ID of the partner's MCP directory listing (the listing's public ID), as that app reported it at the time it sent the file. The value is not independently verified.

Your assumption does hold for the related `claude_artifact_partner_send_requested` activity, where the field of the same name is required.